**Which claim should I match on for Google or GitHub Actions?**

*For our self-hosted Claude Managed Agents server, I planned to let in anyone whose token `email` is a company address. Good enough?*

Avoid `email`: a personal account can carry a company address. Google and GitHub Actions share one issuer URL among all their customers, so you need a claim whose values nobody but your own callers holds. Name that claim in `groups_claim`, the issuer entry field that tells the server which claim to match against `roles`.

For GitHub Actions, a suitable claim is `repository_owner_id`:

```yaml
groups_claim: repository_owner_id
```

Google's tokens contain no groups, so use `sub` there:

```yaml
groups_claim: sub
```

Then list each permitted value, in quotes and without wildcards, as a `group` under `roles`.